While reading activity output from a colleague's agent, a QA engineer named Henrik sees entries such as `mcp__git__git_log` and wonders where the double underscores come from. He also needs to know what to put in the list of permitted tools for his own copy.

Those names follow the pattern that the Claude Agent SDK uses for tools supplied by an MCP (Model Context Protocol) server: `mcp__<server>__<tool>`. With the Git MCP server registered under the name `git`, its tools appear as `mcp__git__git_log`, `mcp__git__git_status` and `mcp__git__git_branch`.

The Claude Cookbook's Python example does not list the tools one by one. It allows the Git server's tools with the server prefix:

```python
options = ClaudeAgentOptions(
    model="claude-opus-5-5",
    mcp_servers=git_mcp,  # dictionary defining the server named "git"
    allowed_tools=["mcp__git"],
)
```

A server named `github` works the same way: `allowed_tools=["mcp__github"]` covers tools such as `mcp__github__search_repositories`.